**Worked Example: A Design-to-Development Handoff Across Four Services**

Anthropic's "The Complete Guide to Building Skills for Claude" names multi-MCP coordination as Pattern 2 and recommends it when a workflow spans multiple services. Each MCP is a connection to one service, and the guide's sample handoff uses four of them in four phases.

**Phase 1, design export (Figma MCP).** The skill exports design assets from Figma, generates design specifications and creates an asset manifest.

**Phase 2, asset storage (Drive MCP).** A project folder is created in Drive, all assets are uploaded, and shareable links are generated.

**Phase 3, task creation (Linear MCP).** Development tasks are created, asset links are attached to them, and they are assigned to the engineering team.

**Phase 4, notification (Slack MCP).** A handoff summary goes to #engineering with asset links and task references.

Two of the pattern's four key techniques are visible in that outline. Clear phase separation appears in the one-service-per-phase layout, and data passing between MCPs appears in the links that are generated in the Drive phase and then used in the Linear and Slack phases. The other two techniques the guide lists are validation before moving to the next phase and centralized error handling.

The handoff can be read next to the guide's description of a problem-first skill. Such a skill begins from a need, for instance "I need to set up a project workspace," and orchestrates the right MCP calls in the right sequence. In the guide's words, "Users describe outcomes; the skill handles the tools."